**Win32 in the Zoom Video SDK Windows decision matrix**

Win32 is the native C++ UI approach for the Zoom Video SDK on Windows, and it uses the SDK directly with no wrapper. The decision matrix in the Zoom plugin's UI Integration Guide for Zoom Video SDK Windows (Anthropic's knowledge-work-plugins repository) recommends Win32 in two cases. The first is a need for best performance, because with the Canvas API the SDK renders the video directly. The second is a C++ codebase, because Win32 adds no interop overhead.